**Q: Test setup went green on our Enterprise Frontier Safeguards S3 bucket, so our narrow AWS organization policy exception is fully verified. Can I close the ticket?**

Not on that evidence alone. **Test setup**, the Claude Console check for Enterprise Frontier Safeguards (EFS) customer-owned storage on Amazon S3 (in beta), never tries the setup's `review` role. A pass therefore says nothing about whether your exception covers Anthropic's IAM roles whose names start with `anthropic-review-broker-`. Read the exception yourself and confirm that it allows `sts:AssumeRole` and `sts:SetSourceIdentity` for that prefix as well as for `anthropic-storage-broker-`, the other prefix that Anthropic's callers use.